A two-person team runs a remote MCP server that lets Claude look up tide tables for charter boat operators. After submitting it to Anthropic's directory as an MCP connector, they waited for it to appear on its own and wondered whether a person had to test it first.

By default, the check is automatic. Each MCP connector submitted to the directory is scanned for policy compliance and, by default, approved as a Community connector. Approval does not finish the job: the developer then publishes the connector. The team should open the developer portal at claude.ai/directory/manage, check the submission's state, and publish once it is approved. Hands-on testing by a reviewer happens when Anthropic escalates a listing to Verified review, which it may do.